**Full platform list for the browser and computer toolsets**

*Procurement hasn't picked a cloud yet. Which platforms can run the SDK toolsets, and how much does the choice affect the agent code?*

The browser and computer toolsets in Anthropic's Python and TypeScript SDKs are in beta on six platforms:

- Claude API
- Amazon Bedrock
- Claude Platform on AWS
- Claude Models on Google Cloud (Anthropic managed)
- Claude Models on Google Cloud (Google managed)
- Microsoft Foundry

The choice determines which client you construct. `Anthropic()` in Python and `new Anthropic()` in TypeScript create a client that calls the Claude API. On any of the other five platforms, create that platform's SDK client in its place. Each platform's documentation page shows its client.